A reader of a dataset profile gets four parts in order: basic size and coverage (rows, columns counted by type, date range), a summary table of columns, quality problems flagged with their severity, and a numbered list of analyses to try next. Their headings are Overview, Column Details, Data Quality Issues and Recommended Explorations, all under the title `## Data Profile: [table_name]`. This is the output format specified for the `/explore-data` skill, which belongs to the data analyst plugin in Anthropic's knowledge-work-plugins GitHub repository.